Phase 4, Final Review, closes the Build Configuration Incrementally pattern in the interactive-commands reference of the plugin-dev plugin's command-development skill (anthropics/claude-plugins-official). In this phase the example Claude Code slash command presents the complete configuration and asks for confirmation with AskUserQuestion, the tool that shows questions with options. The user can save and apply, start over, or edit specific settings.

```markdown
Question: "Is this configuration correct?"
Options:
  - Yes (Save and apply)
  - No (Start over)
  - Modify (Edit specific settings)
```